Alt text, human-readable descriptions of media, and quality checks on visual copy (called visual-copy QA) are the accessibility outputs that one skill produces for organic Bluesky posts. That skill belongs to the Bluesky Posts Skills plugin, which Automations.app makes and lists in the Claude marketplace, and its identifier within the plugin is `bluesky-accessible-media`.